**My CI check fails any eval variant folder that has no `summary.json`, because I figured the report builder in the claude-api skill needs it. Too strict?**

Yes, you can relax that rule. `summary.json` is optional, and a variant without it is valid: the report builder falls back to the first line of the same variant's `change.md`.

Point the check at the files whose absence does cost you something. Every variant needs `results.jsonl` and its `traces/<id>_rep<k>.json` transcripts. Non-baseline variants such as `v1` also need `change.md`, `change.patch` and the before/after snapshot pairs. Since the fallback reads the first line of `change.md`, make that line a short descriptive name for the variant.